**Locating a button in a 4K screenshot**

A 3840x2160 px image sent to Claude Opus 5.6 is downsized to 2576x1449 px before processing. If the prompt asks where a button sits, the numbers returned are pixels in the downsized version, and plotting them directly on the original puts the mark in the wrong place. Rescaling the values, or resizing the image ahead of the request, fixes the mismatch. The position is still an approximation that needs checking. This behavior belongs to the coordinates and bounding boxes part of Claude vision.